**Lesson: where the parts of a tunneled MCP server URL come from**

MCP tunnels on Claude Platform (research preview) let Claude reach MCP servers through a tunnel stack, which Anthropic's Helm chart installs on Kubernetes. Every tunneled server gets a URL of the form `https://<route>.<your-tunnel-domain>/<path>`. The subdomain `<route>` is a key you chose under `gateway.config.routes`. The `<path>` is whatever the upstream MCP server serves at.

```yaml
gateway:
  config:
    routes:
      echo: http://hello-mcp:9000
```

This entry points at Anthropic's sample MCP server, which is then reached at `https://echo.<your-tunnel-domain>/mcp`.

Renaming the key from `echo` to `greeter` changes the subdomain. Route edits are routine changes, like replica count or NetworkPolicy, and you apply them by editing `values.yaml` and upgrading:

```bash
helm upgrade mcp-tunnel \
  oci://us-docker.pkg.dev/anthropic-public-registry/charts/mcp-tunnel \
  --version 2.1.0 \
  -n mcp-tunnel \
  -f values.yaml
```

Two details of this command matter. It carries `--version`, as every `helm upgrade` of this chart should, because without it Helm may pull a newer chart than you expect. It also passes a complete file with `-f` and avoids `--reuse-values`. A rename deletes the old key, and Helm's deep merge under `--reuse-values` can leave a deleted route in place without reporting anything.

The end-to-end test runs from Anthropic's side. Put the new URL into a Managed Agent session or a Messages API request. When that attempt fails, read the logs of both the proxy container and the cloudflared container:

```bash
kubectl -n mcp-tunnel logs deploy/mcp-tunnel -c mcp-proxy
kubectl -n mcp-tunnel logs deploy/mcp-tunnel -c cloudflared
```